**The token counting endpoint applies summaries but never writes one**

`/v1/messages/count_tokens` is the Claude API endpoint for counting the tokens in a prompt. It has a fixed relationship with threshold compaction, the beta feature (header `compact-2026-01-12`) that summarizes older context once input tokens reach a set threshold. Any `compaction` block already present in the prompt, meaning a summary produced by an earlier request, is applied during the count. The endpoint does not start a fresh compaction. Developers call it to learn the effective token count of a conversation that has been compacted before.